An eval's failure count is supposed to reflect cases that the tested Claude model, prompt or configuration got wrong. If errors in the surrounding infrastructure land in that same count, the score mixes two different things and is likely to mislead anyone choosing between systems on the strength of it. An auditor who finds this pattern puts it near the top of the report to the eval's owner. The pattern is known as scoring infrastructure (infra) errors as failures, and it sits in the high-severity group of eval flaws.